Some tasks belong to a whole team: several people need to watch the progress and redirect it. Cowork and Claude Code don't fit that need well, since each runs on one person's access and only that person sees the work. The product that fits is Claude Tag. It lives in Slack channels, its work is visible to every channel member, and it uses service-account credentials an admin assigns to each channel, plus your personal connectors for your own tasks if you approve.